**More informative API error text in Rust**

The text of an API error in the Anthropic SDK for Rust has included the error type and its details since 2026-12-16. On that date the SDK also learned two new error codes, `organization_media_urls_disabled` and `organization_mcp_servers_disabled`, and the configuration error type `ConfigError` received `downcast_ref`. All three improvements were part of version 0.2.0.